The gray predicted text in Claude Code's input box is called a prompt suggestion, and it is on by default for a claude.ai or Console account with telemetry on. You can hide it by switching off **Prompt suggestions** in `/config`. For a single session, `CLAUDE_CODE_ENABLE_PROMPT_SUGGESTION` in the environment overrides whatever the settings say. In a user, project, local, or managed settings file, the Boolean to change is `promptSuggestionEnabled`: `{"promptSuggestionEnabled": false}` replaces the default of `true`.